Amara's server for a sports-league scheduling service has grown into one enormous TypeScript file. Type definitions, API calls, validation rules and tool code are all mixed together, and she wants a sensible way to split them. The project depends on v1 of the MCP TypeScript SDK.

The Node/TypeScript guide in Anthropic's mcp-builder skill gives each kind of code a place under `src/`:

```
src/
├── index.ts
├── types.ts
├── tools/
├── services/
├── schemas/
└── constants.ts
```

`index.ts` is the main entry point, where `McpServer` is initialized. `types.ts` holds TypeScript type definitions and interfaces. `tools/` holds tool implementations, one file per domain. `services/` is for API clients and shared utilities, and `schemas/` is for Zod validation schemas. `constants.ts` keeps shared constants such as `API_URL` and `CHARACTER_LIMIT`. Amara can move her API calls to `services/` and her validation rules to `schemas/`.